**We're on Claude Platform on AWS. Do I send the same bearer API key as in the regular example to list a skill's versions?**

The AWS example works differently: it signs the request with AWS SigV4 and names the workspace in a header. Here is the beta List Skill Versions call on Claude Platform on AWS:

```bash
curl https://aws-external-anthropic.$AWS_REGION.api.aws/v1/skills/$SKILL_ID/versions \
    -H 'anthropic-version: 2026-10-21' \
    --aws-sigv4 "aws:amz:$AWS_REGION:aws-external-anthropic" \
    --user "$AWS_ACCESS_KEY_ID:$AWS_SECRET_ACCESS_KEY" \
    -H "x-amz-security-token: $AWS_SESSION_TOKEN" \
    -H "anthropic-workspace-id: $ANTHROPIC_AWS_WORKSPACE_ID"
```

The region appears twice, in the host name and in the `--aws-sigv4` string. Your access key ID and secret go to `--user`, the session token goes in `x-amz-security-token`, and `anthropic-workspace-id` carries the workspace ID. The path stays `/v1/skills/$SKILL_ID/versions`.